# How Claude Code finds a plugin marketplace and its plugins

A plugin marketplace in Claude Code is defined by one file, `marketplace.json`. The file records the marketplace's name, its owner, and a list with one entry for each plugin. Two different objects are called a "source", and each answers a different question.

**The plugin source** lives inside the file. Every plugin entry has one, and it tells Claude Code where to fetch that particular plugin.

**The marketplace source** is a separate object. It tells Claude Code where to fetch the marketplace file itself. This object comes into existence in one of two ways. You can write it in settings, where `source` values are used in `extraKnownMarketplaces`, `strictKnownMarketplaces`, and `blockedMarketplaces`. Alternatively, Claude Code builds it for you when you run `claude plugin marketplace add`.

A maintainer who wants to change where one plugin comes from therefore edits that plugin's entry in `marketplace.json`. An administrator who wants to point at the whole marketplace works with a marketplace source in settings.

## Where the file goes

The file is saved at `.claude-plugin/marketplace.json` within the marketplace's directory. The directory that holds `.claude-plugin/` is called the marketplace root. If the file is at `team-tools/.claude-plugin/marketplace.json`, the root is `team-tools/`.

The root matters for plugin sources that are relative. Claude Code resolves each of them from the marketplace root, even though the file that contains them sits one level down in `.claude-plugin/`. In the example, a relative source starts from `team-tools/`, and writing it as though it started from `team-tools/.claude-plugin/` points to the wrong place.